While writing a nightly import job, a data engineer at a university wonders whether her report on what staff created with Claude will arrive in pages, or be cut down to the top entries. She is ready to write a loop that fetches more results.

For artifact activity in the Claude API's beta organization Analytics API, the response is the full set of non-empty buckets, not a ranked or paginated list. The reason is size. Artifacts are bucketed by canonical MIME type, which has 8 values including `other`, crossed with shared versus private. The documentation calls this "a small finite cube."

Two consequences follow for her job. She reads the returned buckets as the complete set, without treating their order as a ranking. And since only non-empty buckets appear, a given combination of type and sharing status can be absent from a day's data.